The per-user membership paths of the Admin API follow one pattern at two levels of a Claude Console organization: `POST` changes the member's role and `DELETE` removes the member.

```
POST   /v1/organizations/users/{user_id}
DELETE /v1/organizations/users/{user_id}
POST   /v1/organizations/workspaces/{workspace_id}/members/{user_id}
DELETE /v1/organizations/workspaces/{workspace_id}/members/{user_id}
```

Adding people uses `POST /v1/organizations/invites` for the organization and `POST /v1/organizations/workspaces/{workspace_id}/members` for a workspace. All six change who has access, so they are sensitive actions, which by default need an access token with the `org:admin` scope instead of an API key.